Siobhan edited a form template in the instruction folder that her MCP server gives Claude for a surveying firm. Claude has stopped using the template, and she is tempted to mark the folder's contents as `"dynamic"` to skip the bookkeeping.

Skills over MCP doesn't allow that: `"dynamic"` must not be sent. In each `skills/list` entry, the `resources` array lists every file in the skill's folder once, including `SKILL.md`. Each item has a `uri` such as `skill://pdf/templates/form.md`, a `digest` made of `sha256:` and 64 lowercase hex digits, and a `size` giving the byte count:

```json
{
  "uri": "skill://pdf/SKILL.md",
  "digest": "sha256:ee6024f82b2b67a88a67e49b6a8e90d82ce5084f5e5df5cb26c7a3c6d392b3ae",
  "size": 89
}
```

Claude uses a loaded skill's file only if it was listed and its bytes match. Siobhan's edit changed the bytes, so she recomputes the template's `digest` and `size` and updates the entry.